Link cards in the Claude apps for iPhone and Android ask first when tapped: the app requests confirmation before it opens the link outside the app. Android has one exception, which is that a site the user chose to remember opens without asking. Anthropic described this behavior in the claude.com changelog entry that brought quiz, translation, and link cards to mobile.